A language-learning game sends short, non-streaming requests to Claude from its C# server. The developer assumed that every call could wait ten minutes, yet a stalled one gave up much sooner, even though nobody had configured a time limit.

The default timeout in the Anthropic C# SDK depends on the request. Non-streaming requests time out after 10 minutes by default, but when `MaxTokens` is below 20,000 the limit is shorter, down to 30 seconds. The game's request falls in that lower range:

```csharp
MessageCreateParams parameters = new()
{
    MaxTokens = 1024,
    Messages = [new UserMessageParam { Content = "Hello, Claude" }],
    Model = Model.ClaudeOpus5_6,
};
```

Because 1024 is under 20,000, this Claude API call doesn't get the full 10 minutes. A developer who wants a specific limit can choose one with the `Timeout` option on `AnthropicClient`.